A startup's literature-review tool calls the Claude API directly and lets researchers pick a model from a dropdown. The developer wants every long review to carry a token allowance that Claude paces itself against, and he must decide which dropdown entries get that option.

Task budgets provide this: an advisory token count for a full agentic loop, in beta on the Messages API. On the Claude API, these models support task budgets:

- Claude Fable 5.2, Claude Fable 5.1 and Claude Fable 5
- Claude Mythos 5.2, Claude Mythos 5.1, Claude Mythos 5 and Claude Mythos Preview
- Claude Opus 5.6, Claude Opus 5.5, Claude Opus 5, Claude Opus 4.8 and Claude Opus 4.7
- Claude Sonnet 5.6 and Claude Sonnet 5.5
- Claude Haiku 5.5

For those entries, his code adds `output_config.task_budget` and the beta header `task-budgets-2026-03-13` to the request.